# Worked example: one curl call to the Claude Messages API with a tool

This request sends a greeting to `claude-opus-5-5` and defines one tool.

```bash
curl https://api.anthropic.com/v1/messages \
    -H 'Content-Type: application/json' \
    -H 'anthropic-version: 2026-10-21' \
    -H "Authorization: Bearer $ANTHROPIC_API_KEY" \
    --max-time 600 \
    -d '{
          "max_tokens": 1024,
          "messages": [{"content": "Hello, world", "role": "user"}],
          "model": "claude-opus-5-5",
          "stream": false,
          "system": [{"text": "Today'\''s date is 2024-06-01.", "type": "text"}],
          "thinking": {"type": "adaptive"},
          "tools": [
            {
              "input_schema": {
                "type": "object",
                "properties": {
                  "location": {
                    "description": "The city and state, e.g. San Francisco, CA",
                    "type": "string"
                  },
                  "unit": {
                    "description": "Unit for the output - one of (celsius, fahrenheit)",
                    "type": "string"
                  }
                },
                "required": ["location"]
              },
              "name": "name"
            }
          ]
        }'
```

Three headers go with the call to `https://api.anthropic.com/v1/messages`. `Content-Type: application/json` declares the body format, `anthropic-version: 2026-10-21` selects the API version, and `Authorization` carries the API key as a bearer token taken from the `ANTHROPIC_API_KEY` variable. The curl option `--max-time 600` is also set.

In the body, `max_tokens` is 1024, `messages` holds a single `user` turn, and `stream` is `false`. The `system` field is an array with one text block that states a date, and `thinking` has the type `adaptive`.

The entry in `tools` is an object with two keys, `name` and `input_schema`. Its schema describes an object with two string properties, `location` and `unit`, each with a description. Only `location` is listed under `required`.

This body is small and uncompressed. An application that compresses much larger bodies should know that the request size limit also applies to the decoded content. When a compressed body exceeds the limit once decoded, the Messages API returns HTTP 413 with `error.details.error_code` set to `request_body_too_large_after_decoding`.